What a customer ordered and what has shipped are two separate reads for the Claude for Manufacturing plugin. On Oracle NetSuite they map to the records `salesorder` and `itemfulfillment`. A plant on Infor M3 gets its shipped lines through a pair of calls, `MWS411MI_LstDelLnByOrd` together with `DRS100MI_LstShipment`, while its sales orders arrive through a single call named `OIS100MI_SearchHead_LimitedOutput`.